**Doesn't the compliance activity feed only log changes? I'd like to know when people look at our usage reports.**

Views of usage reports are logged too. The Compliance API endpoint `GET /v1/compliance/activities` has one activity type for each of two reports:

- `platform_usage_report_claude_code_viewed` means the Claude Code usage report was viewed.
- `platform_usage_report_messages_viewed` means the messages usage report was viewed.

Each activity includes an `actor`, plus the optional `id`, `created_at`, `organization_id` and `organization_uuid` fields. To narrow the feed to specific types, use the `activity_types[]` query parameter, which cannot be combined with `exclude_activity_types[]`. The list is paginated, and a page can hold fewer than `limit` activities while `has_more` is `true`, so keep paging until `has_more` is `false`.